**Q: I've only got one product photo. Surely the image-to-video model is the simpler choice in QuickDesign, and Claude can just pick it without asking?**

That isn't how the QuickDesign skill sees it. Its card for `seedance-2.0-i2v` (Seedance 2.0 Image-to-Video) states there is no scenario where i2v is "simpler" enough to justify silently choosing it over `seedance-2.0-r2v`, the reference-to-video model. The reason given is that R2V cleanly accepts a single `--reference-image`, and from the user's perspective that flag works exactly like i2v's `--image`. Your one photo can go into R2V just as easily, so having a single image gives Claude no grounds to switch models without telling you.